An administrator runs Claude Code on air-gapped Linux hosts. Bubblewrap, the `bwrap` program that wraps each sandboxed command, is a vendored copy stored in `/opt/admin`, a folder that isn't on `PATH`.

The setting `sandbox.bwrapPath` points the sandbox at that copy. It works on Linux and WSL2 only and belongs in managed settings only:

```json
{
  "sandbox": {
    "enabled": true,
    "bwrapPath": "/opt/admin/bwrap"
  }
}
```

Claude Code uses the path twice: for the startup dependency check, and whenever it wraps a sandboxed command.

The value must be a string holding an absolute path. If the administrator wrote a relative path, Claude Code would drop it and look for `bwrap` on `PATH`, exactly as it does when the key is unset. On these hosts that lookup wouldn't reach the vendored copy.